Before letting her team rely on Claude to track upcoming company events, a director of research named Helen wants to know what order the work happens in, so she can tell where an analyst should check it.

The catalyst-calendar skill, part of the equity-research plugin in Anthropic's anthropics/financial-services repository, lays out a five-step workflow. First, it defines the coverage universe, meaning the companies, sector focus and time horizon to track. Second, it gathers catalysts, the upcoming events for each company. Third, it builds a calendar view, a table of those events. Fourth, it writes a weekly preview that looks forward. Fifth, it produces the output, which includes an Excel workbook and a preview note. The repository's README says that outputs are staged for human sign-off, and these five stages give Helen a map of what her analysts will be reviewing.